After blocking a Slack tool for the interns' custom role, Tomás wonders whether he must repeat the job for phones, desktops and developer terminals. His agency is on a Claude Enterprise plan, and the interns' role is set to "Custom."

He doesn't need to. Connector permissions are enforced on Anthropic's servers, so they apply on every Claude surface that routes connector traffic through Anthropic:

- Claude on web and desktop has full enforcement, with blocked connectors hidden and blocked tools grayed out.
- Claude Mobile (iOS and Android) is enforced.
- Claude Cowork (cloud and desktop) behaves the same as web.
- Claude Code is enforced, and blocked tools are rejected and appear as disabled.

One setting on the Connectors tab of the role editor covers all four. The coverage extends to connectors the organization added, not to ones a member runs locally or to Cowork on a third-party platform.